Claude Tag, Anthropic's @Claude product for Slack, lets teams shape how Claude works in each channel using skills and instructions. Teams can also give Claude access to tools and data, so that it takes action on their behalf and posts the results. It can share work right in the thread, in the format the team needs.